**Turning Claude off in one Slack channel**

Claude is on by default in Claude Tag when neither the channel, its workspace nor the organization's Slack defaults say otherwise, because the fallback value is `true`. To switch it off for a single channel, store `false` there:

```json
{"settings": {"enabled": false}}
```

The channel is the nearest level, so its value wins over broader ones. The boolean doing this work is the `enabled` setting of the Claude Tag API (beta, Claude Enterprise only).